**Scan project member and visibility activities**

`claude_code_security_scan_project_member_updated` and `claude_code_security_scan_project_visibility_updated` are the two Compliance API activity types that describe access to a Claude Code Security scan project. The member type is recorded when one person's access to the project is granted, changed or revoked. The visibility type is recorded when the project is shared with the organization or made private. Both are accepted by the `activity_types[]` filter on `GET /v1/compliance/activities`.

```
GET /v1/compliance/activities?activity_types[]=claude_code_security_scan_project_member_updated
```